Developers who use Claude Code through Amazon Bedrock, Microsoft Foundry or Google Cloud's Agent Platform have no way, in those configurations, to pick up their local session from claude.ai/code or from the Claude app for iOS and Android. The same holds for anyone signing in through an enterprise Claude apps gateway. In each of these four setups, the feature that would provide the connection, Remote Control, is not available.